Which log does a signed checkpoint describe? In the beta transparency log for Access Transparency on Claude Platform, the checkpoint says so itself. This short text document states three things: the current size of the log, the root hash committing to all of its leaves, and a fixed string naming the log. That string is the origin, written `axt.anthropic.com/<your organization UUID>`. Each organization has one log and one origin, and the origin does not change during the organization's lifetime.